`files_from_dir`, imported from `anthropic.lib` in the Claude Python SDK, uploads a whole directory as the files of a custom Agent Skill. Passed to `client.skills.versions.create` along with a `skill_id`, it publishes the directory as a new version of that Skill. This suits versioning well, because each version is a complete snapshot and omitted files are not carried over.

```python
import anthropic
from anthropic.lib import files_from_dir

client = anthropic.Anthropic()

new_version = client.skills.versions.create(
    skill_id="skill_01AbCdEfGhIjKlMnOpQrStUv",
    files=files_from_dir("financial_skill"),
)
```